**Q: Does Anthropic train on what we send through the API?**

Not unless you opt in. Anthropic does not use data shared through its commercial products to train its models, and the Anthropic API is one of those products, as is Claude for Work (Team and Enterprise plans). There is one exception: a customer can choose to participate in Anthropic's Development Partner Program. If you haven't chosen to join that program, the data you share through these commercial products isn't used for model training. This answer concerns commercial products only; Claude Free, Pro and Max, and Claude Code used from accounts on those plans, are consumer products covered separately.